# Decision Guide: Redirecting a Request Away from Westlaw Deep Research

The `cocounsel-legal:deep-research` skill, part of the CoCounsel Legal plugin, runs Westlaw Deep Research, a service that produces written reports on U.S. law. The skill lists categories of request that it does not fit. For these, Claude is instructed to explain briefly that the skill isn't the right fit, point the user to the suggested alternative, and then make no further use of Deep Research for that task.

**Is the user after a single text or a keyword query?** The traditional search box on Westlaw is the suggestion for retrieving the full text of a specific document, for summarizing what one statute, regulation, or treatise says on its own, and for Terms and Connectors (boolean) queries.

**Does the request concern statistics or people?** Analytics questions, such as how often a justice ruled in favor of a side, go to Litigation Analytics on Westlaw. So do requests for information about specific judges, attorneys, or parties.

**Is something to be produced or carried out?** Drafting legal documents, forms, or templates belongs with CoCounsel, as do commands for the execution of tasks.

**Does the geography exceed the limits?** Foreign or non-U.S. law calls for a country-specific version of Westlaw, such as Westlaw UK or Westlaw Canada, or for Westlaw International. A comparison across more than three jurisdictions calls for AI Jurisdictional Surveys on Westlaw.

**Must the results be complete?** An exhaustive list of results is a job for Boolean search or Precision Research on Westlaw. An exhaustive review of fact patterns ("Find all cases discussing...") goes to Precision Research on Westlaw.

**Is the user looking for potential causes of action?** The suggestion is Claims Explorer on Westlaw.